**I sign in with SSO and MFA through aws-vault, and it sometimes takes over a minute. Claude Code gives up before I'm done. Can I give it more time?**

Yes. Claude Code allows 60 seconds for the AWS default credential provider chain to resolve, and `CLAUDE_CODE_AWS_CHAIN_RESOLVE_TIMEOUT_MS` raises that limit. The value is in milliseconds, so 120 seconds is written like this:

```bash
export CLAUDE_CODE_AWS_CHAIN_RESOLVE_TIMEOUT_MS=120000
```

The setting is intended for your situation: an interactive sign-in that legitimately needs longer, such as SSO with MFA through a wrapper like `aws-vault`. If `AWS default-chain credential resolve timed out` comes from a `credential_process` command waiting on input it can't receive, fix the profile.